**Keys in the Claude Code fork panel**

The fork panel, shown below the Claude Code prompt input with rows for the main session and each fork (a subagent that inherits the conversation), responds to these keys:

- `↑` / `↓` move between rows.
- `Enter` opens the selected fork's transcript so you can send follow-up messages.
- `x` stops a running fork, or dismisses the row of one that is no longer running.
- `Esc` returns focus to the prompt input.

On the main session row, or on the row of the fork whose transcript you opened with `Enter`, `x` types into the prompt instead.